Two symptoms point to the same kind of trouble for timed agent jobs in self-hosted Claude Managed Agents. If a schedule turned paused after a refused run, look for an archived or missing item that it relies on, such as a vault. If a schedule was accepted at creation but every run gets refused, check whether it was made with a personal sign-in and depends on another person's subagent, skill, or memory store. Both are cases of the server refusing a scheduled deployment's runs.